Sofia, a graduate student in linguistics, has a terminal, an Anthropic API key and the ID of a large group of annotation requests that she sent to Claude. She would rather not write a program just to look at the output.

One curl command against the Claude API is enough. The group is a Message Batch, and the Retrieve Message Batch results endpoint streams its results as a `.jsonl` file with one JSON object per request. She sets `MESSAGE_BATCH_ID` to the batch's ID and `ANTHROPIC_API_KEY` to her key, which travels as a bearer credential in the `Authorization` header:

```bash
curl https://api.anthropic.com/v1/messages/batches/$MESSAGE_BATCH_ID/results \
    -H 'anthropic-version: 2026-10-21' \
    -H "Authorization: Bearer $ANTHROPIC_API_KEY"
```

The lines may not follow her request order, so she identifies each one by its `custom_id` field.